**Worked example: converting a lifetime into `ExpiresInSeconds`**

A study-group app written in C# uploads each week's reading to the Claude Files API. The team is weighing four lifetimes for these PDFs. In Anthropic's C# SDK the lifetime is the `ExpiresInSeconds` property of `FileUploadParams`, a whole number from 3,600 (1 hour) to 7,776,000 (90 days), measured from the upload.

| Proposed lifetime | Seconds | Within range? |
|---|---|---|
| 30 minutes | 1,800 | No, under 3,600 |
| 1 day | 86,400 | Yes |
| 7 days | 604,800 | Yes |
| 120 days | 10,368,000 | No, over 7,776,000 |

Seven days matches the reading schedule. The team also notes that the value cannot be altered afterward, so a file uploaded with one day could not be stretched to seven.

```csharp
using System;
using System.IO;
using Anthropic;
using Anthropic.Core;
using Anthropic.Models.Files;

AnthropicClient client = new();

FileMetadata reading = await client.Files.Upload(new FileUploadParams
{
    File = new BinaryContent
    {
        Stream = File.OpenRead("week3.pdf"),
        FileName = "week3.pdf",
        ContentType = new("application/pdf"),
    },
    ExpiresInSeconds = 604800,
});
Console.WriteLine($"{reading.ID} {reading.ExpiresAt}");
```

The property sits beside `File`, and the resulting expiry time is read from `ExpiresAt` on the returned `FileMetadata`. If the `ExpiresInSeconds` line were deleted, `ExpiresAt` would be `null`. That holds for `client.Files` called without a beta header, as it is here; a request that still sends `files-api-2025-04-14` receives the field only when an expiry was set.

One teammate asks whether the reading is certain to be erased on day seven. The setting makes no such promise, since expiry is not a guaranteed-deletion control. Anyone who wants to lean on it for data handling should first read the File expiration section of the Claude Platform Files API documentation.